A marina-management app marks its berth-fee review as dead the moment any error appears, then staff notice results continuing to come in. The error was a `session.error` from Claude Managed Agents (beta). It lands on the failing thread's stream when something the session depends on fails, such as the model, an MCP server, credentials, or billing. Here, one helper's credentials for the harbor system had failed.

Such an event doesn't by itself end a workflow run, the execution of the program the agent wrote to run its helpers. The run ends over it only when the failure makes one of the run's threads fail and the workflow lets that end the run; the result is then an error of type `program_error`. The app should record the `session.error` and wait for `workflow_run.status_ended`. Even a `completed` result can hide failed work, which the threads' events reveal.